**I've always tapped a number to choose a theme or an output style in Claude Code. That still works, doesn't it?**

It stopped working in Claude Code 2.1.286: number keys no longer pick a style in the output style picker or a theme in the theme picker. Both pickers changed in other ways in that release. The output style picker now opens on your current style instead of Default, and each style's description sits on the line under its name. The theme picker became a scrolling list that fits your terminal instead of pushing the preview off screen.